**Q: Job-site photos for quoting: what are they good for, and what not?**

The discovery extraction reference for the proposal-builder skill, part of Anthropic's Small Business plugin, says photos are excellent for some things and worthless for others, and that honesty about which is which keeps the owner out of trouble.

By its account, photos can establish equipment make and model from a nameplate, visible condition and age, access constraints, obvious obstructions, approximate layout, and what is already installed.

They cannot establish dimensions without a reference object, what is behind or above anything, the condition of concealed components, code compliance, or capacity.